`container.id` is the field in a Claude API response that identifies the sandboxed container used by the code execution tool, the server-side tool that runs code on Anthropic's infrastructure. Extract this value from one response and pass it to subsequent requests, and those requests reuse the same container. Reuse preserves files. It also preserves Python variables when programmatic tool calling is in use, the feature in which Claude composes tool calls into a script that runs inside the container.